Leila's invoice-checking agent behaves differently on each colleague's laptop, and she traces the cause to personal and per-project configuration files that each machine has accumulated. She wants runs that ignore those files.

The `settingSources` option of the TypeScript Agent SDK controls which filesystem settings load. Left unset, it follows the CLI defaults, which means all sources. Passing an empty array disables user, project, and local settings:

```typescript
query({
  prompt: "Check these invoices",
  options: { settingSources: [] },
});
```

An empty array does not switch off what administrators manage. Endpoint-managed policy loads regardless of this option. Server-managed settings are fetched when the session authenticates with an organization credential on an eligible configuration. Leila's runs on a company-managed laptop therefore still follow that policy.